**Leftover blocks that look usable but aren't**

Picture an agent whose Claude API response contains a paragraph of text followed by a fully formed request to call a file-writing tool. Neither is safe to act on until the stop reason is known. If the response was refused partway through, all of `content` gets thrown away as incomplete, including the `tool_use` block, which stays unexecuted. The sign is that `stop_reason` reads `"refusal"` where `"tool_use"` would otherwise have appeared.